`@anthropic-ai/foundry-sdk` and `@anthropic-ai/sdk` are two Anthropic packages for TypeScript that reach Claude by different routes. The first, the Anthropic SDK for Microsoft Foundry, accesses the Claude API via Microsoft Azure AI Foundry. The second is the package for the direct Claude API at api.anthropic.com. The `foundry-` part of the name marks the package that goes through Microsoft's platform.